**Q: Do I always have to rescale the coordinates Claude gives me for an image? A coworker says yes, every time.**

No, it depends on whether the image was resized. Each Claude model has image limits: a maximum long edge in pixels and a maximum number of visual tokens (the units an image is counted in). An image within both limits is left at its size, so the coordinates Claude returns line up with your file directly and need no conversion.

An image over the limits is downscaled before Claude processes it. Claude's coordinates then refer to the downscaled version, and you have to convert them back before applying them to the original. Check your image against the limits of the model you are calling to find out which case applies.